**Q: ic-memo skill in anthropics/financial-services: when is it meant to be used, and what wording triggers it?**

Its description names three situations: preparing for investment committee (IC), writing up a deal, or creating a formal recommendation. The skill, which sits in the valuation-reviewer agent plugin of Anthropic's financial-services repository and drafts memos for private equity deal approval, lists five trigger phrases:

- "write IC memo"
- "investment committee memo"
- "deal write-up"
- "prepare IC materials"
- "recommendation memo"

An associate who needs to put a private equity deal in front of the committee could, for example, ask for a "deal write-up" or say "prepare IC materials".